**Q: I'm writing typed wrappers around the Anthropic Python SDK and annotated every list call as returning `SyncPage`. That's the page type for all of them, right?**

Not for all of them. These list methods use two different page types, `SyncPage` and `SyncPageCursor`:

```python
client.messages.batches.list(**params)            # SyncPage[MessageBatch]
client.models.list(**params)                      # SyncPage[ModelInfo]
client.files.list(**params)                       # SyncPageCursor[FileMetadata]
client.skills.list(**params)                      # SyncPageCursor[Skill]
client.skills.versions.list(skill_id, **params)   # SyncPageCursor[SkillVersion]
```

Your `SyncPage` annotation is correct for message batches and models. It needs to change to `SyncPageCursor` for files, skills and skill versions. In each case, the name in square brackets is the type of item that the page holds.